**Q: "House style" in claude-for-legal's brief-section-drafter: what does it cover?**

Four things, according to the brief-section-drafter skill in Anthropic's claude-for-legal repository:

- **Citation format:** Bluebook, ALWD or local, matched exactly. Signals, pincites and parentheticals follow house practice and are confirmed against the local rule.
- **Structure:** how the firm organizes arguments, such as CRAC, topic sentences first, or headings that argue versus headings that describe.
- **Tone:** aggressive ("Defendants' argument is meritless") or measured ("The evidence does not support Defendants' position"), matching the seed brief.
- **Length:** set by the local rule or the judge's standing order.